The organization role is the role that a member holds across an entire Claude Platform organization, as distinct from a role held in a single workspace. It determines whether the member can create three kinds of API key: service account keys, keys for the default workspace, and keys scoped to the organization. The default workspace is the one that every organization has, and access to it follows each member's organization role.